An engineering manager faces a review queue that grows every week and hundreds of services stuck on old platforms. Before proposing automation, he needs evidence that such work has been done in bulk, and he wants to know whether people stayed involved.

Anthropic's case study on Mercado Libre, the Latin American e-commerce and financial technology company, reports on both points. It says Claude ran the company's wide-scale autonomous changes. Over the year before the case study, agents reviewed more than 500,000 code submissions and migrated roughly 9,000 services to newer platforms. The case study states that these agents worked with human oversight, so the manager's proposal should carry that condition along with the numbers. For scale, Mercado Libre's infrastructure spans 40,000 microservices.